Federated authentication to the Claude API, through Workload Identity Federation, is only as strong as the upstream identity provider (IdP) that signs the workload's JWT. The tokens are short-lived, and that limits the harm when one leaks, but federation alone is not a complete security solution. For defense in depth, combine it with controls that your IdP already supports: workload identity binding, conditional access, and audit logging.